**Two of our services reach Claude differently: one through Amazon Bedrock, the other through Claude Platform on AWS. Can both give the agent persistent notes with the memory tool, or only one?**

Both can. AWS offers three routes to the Claude memory tool: Amazon Bedrock, Amazon Bedrock (bedrock-runtime), and Claude Platform on AWS. On every one of them the tool is Available through the Messages API, and all models are supported.

Persistent notes are what the memory tool provides. Claude writes what it learns to files under `/memories` and reads them back in later sessions. Because the tool is client-side, each of your services runs the requested file operations itself against storage you control, whichever of the three AWS routes it uses to call Claude.